**Q: Surely Anthropic has a hard number for how often CLUE catches threats that its human analysts would have missed?**

It did not have one when it published "How Anthropic's cybersecurity team built a threat detection platform with Claude Code". The Detection Platform Engineering team, which built CLUE (Claude Looks Up Evidence) as Anthropic's detection and response platform, found accuracy harder to quantify than speed. The team reviewed CLUE's dispositions, which are the verdicts assigned to alerts: false positive, true positive, malicious or expected behavior. It also tracked disagreements with those verdicts. However, it was still building the feedback loops needed to understand how often Claude catches something analysts would have missed, and how often analysts catch something Claude would have missed.